The gear menu in the Claude Academy video player holds the playback speed control. Opening it and choosing a speed makes a lesson video run at the selected pace. A second aid, the transcript, sits under the player and gives the video's content as text. Only some lesson videos on Anthropic's learning site have a transcript, so it won't appear on every lesson.